A city library's communications officer is posting a chart of annual visits on the library website. A blind patron who browses with software that reads pages aloud has written in: last year's chart told her nothing.

That software is a screen reader. The data-visualization skill in Anthropic's Data Analyst plugin gives Claude three instructions for making charts accessible to it:

- Include alt text, a written description attached to the image, that describes the chart's key finding.
- Provide a data table alternative alongside the visualization.
- Use semantic titles and labels, meaning ones that carry the meaning of what is shown.

For the library, the alt text states what happened to visits over the period. The table lists the yearly figures next to the chart, so the patron can reach the numbers themselves. The title and axis labels say what was counted.